# How to Run a Review with `/product-legal:marketing-claims-review`

The marketing-claims-review skill in Anthropic's claude-for-legal repository (product-legal plugin) instructs Claude to work through copy in four steps.

1. **Extract.** List each sentence or phrase that asserts a fact, makes a comparison or promises something. Leave pure puffery off the list.
2. **Classify and check.** Fill in one block per claim:

```markdown
**Claim:** "[exact quote]"
**Type:** [Specific factual | Comparative | Implied | Absolute]
**Substantiation on file:** [Yes — link | No | Unknown]
**Call:** [✅ Fine | ⚠️ Needs substantiation | ⚠️ Needs rewording | 🔴 Cut]
**Suggested fix:** "[alternative phrasing that keeps the energy]"
**Why:** [one line]
```

3. **Check against the product.** Consult the PRD (product requirements document) or ask the PM (product manager) whether the product does what the copy says. Copy is often drafted from an early spec and left unchanged after the product moves on.
4. **Produce the output.** Order the claim blocks with 🔴 first, ⚠️ next and ✅ last.

Match the suggested revision to the asset's length. For anything under 50 words, or a tweet, headline, tagline or short ad, supply the revised copy itself, ready to paste, and never a description of the changes. Between 50 and 300 words, show revised copy with fixes inline. At 300 words or more, give a bulleted diff.

Add a table headed "Substantiation needed before ship", listing each claim, the data it needs and who supplies it: the PM, the data team or engineering.

Include the citation check. It warns that any FTC rules, NAD decisions, state UDAP statutes, sector regulations or platform policies cited were AI-generated and have not been verified against a primary source. They should be confirmed in a legal research tool such as Westlaw or CourtListener, starting with `verify`-tagged citations because their fabrication risk is higher.